`sdk_host.action_state` has two uses on Claude Code's `claude_code.host.mobile_simulator.action` OpenTelemetry event (v2.1.213 or later) for Claude Desktop's iOS Simulator tools. On `press_key`, `set_appearance`, `set_keyboard` and `rotate` calls, it holds the option the action named, such as `"return"` for a key or `"left"` for a rotation. On `tap` calls that pick an on-screen element by its text, it holds the element property compared with that text: `"label"` (the default), `"value"` or `"role"`. The event doesn't contain the text.